Token exchange and token refresh are handled by the SDKs when a workload authenticates to the Claude API with short-lived tokens from its own identity provider. The user's part is to define issuers and federation rules in the Claude Console. This split between Console setup and SDK token handling is how Workload Identity Federation is put to use.